**Worked example: four requests in one session with Netlify Skills**

Suppose a developer is building a site in Claude Code with the Netlify Skills plugin installed. The plugin consists of skills, which are references on Netlify features, and each one is loaded on demand when it is relevant. Its marketplace listing says this gives Claude precise guidance on modern Netlify patterns, APIs and best practices. The four requests below are example prompts from that listing.

**Request 1.** "Create a serverless function that handles POST requests at /api/submit". The relevant topic is serverless functions, for which the plugin teaches the modern Netlify syntax:

```js
export default async (req, context)
```

**Request 2.** "Set up Netlify DB with Drizzle ORM and create a users table". Netlify DB is managed Postgres, and setting up Drizzle ORM for it is one of the practical details that the skills address.

**Request 3.** "Add an edge function for geolocation-based redirects". Here the subject changes to edge functions, where the plugin's material includes middleware with the Deno runtime.

**Request 4.** "Configure image CDN transforms for responsive thumbnails". This request concerns Image CDN, and the matching detail in the plugin is image transformation URLs.

Each request makes a different topic relevant. If the developer went on to caching, project settings or release, the plugin also covers CDN cache control, `netlify.toml` configuration and deployment workflows.